**Getting unstuck in the Research Desk workshop**

Someone who cannot finish a numbered `TODO(workshop-N)` placeholder in Anthropic's Research Desk workshop (GitHub repository anthropics/cwc-workshops) does not have to stop there. One option is to read a completed version of the file next to their own attempt; another is to overwrite the app's file with that completed version. Those completed versions live in `research-desk/solutions`. As they sit there, they are "reference material, not code the server runs", since the app's build leaves them out.